Because procedural rules and their local variants change, rule research has to precede any analysis of a served subpoena in Anthropic's claude-for-legal litigation-legal plugin. Four things are to be found for the forum and subpoena type: limits on the place of compliance, deadlines for objections, privilege-log requirements and the bearer of costs. The governing rule is FRCP 45 in federal matters or the state equivalent elsewhere, cited with pinpoint references and checked for currency. The `/subpoena-triage` skill labels this work Step 0.